**How to set per-tool permission policies in Claude Managed Agents (Python)**

Claude Managed Agents is in beta (beta header `managed-agents-2026-04-01`). A permission policy decides when an enabled tool runs: `always_allow` runs calls without a check, `always_ask` waits for your approval, and `auto` lets the server decide.

1. Choose the policy for the whole toolset and put it in `default_config.permission_policy`.
2. List the exceptions in the `configs` array of the same toolset entry. Each item names one tool and gives it a policy that replaces the default. In C# and Go the array is spelled `Configs`.
3. Pass the result as `tools` when you create the agent.

This Python configuration lets the whole agent toolset run freely, except that bash commands need confirmation:

```python
tools = [
    {
        "type": "agent_toolset_20260401",
        "default_config": {
            "permission_policy": {"type": "always_allow"},
        },
        "configs": [
            {
                "name": "bash",
                "permission_policy": {"type": "always_ask"},
            },
        ],
    },
]
```

An `mcp_toolset` entry accepts overrides of the same shape. There, `name` must be the tool name that the MCP server reports.

Both positions also accept `{"type": "auto"}`: in `default_config` it covers a toolset, and in a `configs` item it covers a single tool. That holds for the agent toolset and for MCP toolsets, while a custom tool carries the setting in its own definition. You have to ask for `auto` explicitly in the API, because no toolset starts with it there. Amazon Bedrock differs: an agent or MCP toolset sent with no policy gets `auto`, or `always_ask` where `auto` isn't available.

Pick `always_ask` over `auto` for any tool whose calls a person must see first. A call that the server allows under `auto` runs with no human review, and what it does might not be reversible.